# How to Start a Zoho Books Close with the month-end-prep Skill

These steps describe what the month-end-prep skill, part of Anthropic's small-business plugin, has Claude do when a month-end close begins on a Zoho Books ledger.

**1. Find a working connector entry.** An unauthorized `small-business:zoho-books` entry is not proof that Zoho Books is disconnected. If the owner's own Zoho Books connector is live beside it, Claude treats Zoho Books as connected and calls the owner's entry, as the "One connector, two registrations" rule in `shared/connector-neutrality.md` directs. Only when no entry works does the "Zoho Books not connected" path apply.

**2. Get the organisation ID once.** Every call takes `organization_id`, which comes from `list_organizations` or `get_organization` and is then reused.

**3. Read the locale if it is missing.** The `get_organization` response carries `country_code`, `currency_code` and `fiscal_year_start_month`. When the business context lacks the country, currency and fiscal year start, Claude reads them here, at the opening of the close. They then apply to each amount and to the thresholds, and they settle whether `/tax-prep` is offered at Step 9 of the close. The plugin's `shared/currency-and-locale.md` holds the rule.

**4. Set the page size before listing invoices.** According to the skill's Zoho Books reference, `per_page` defaults to 10 and can be raised to 200 on invoices. Claude sets it explicitly on `list_invoices`, together with `date_start` and `date_end` for the month.

**5. Keep paging.** Claude requests further pages until `page_context.has_more_page` is false, because one page of results is not the whole month.